**Q: What exactly are sub-agents in a Claude plugin, and do they take turns?**

Sub-agents are specialized helpers that a Claude plugin can include for complex tasks. They can work in sequence, but they can also run in parallel. Each one has its own focus and starts with a fresh context window.

Picture preparing for an account meeting. One sub-agent might research the company, a second might pull data from your CRM, and a third might scan Slack for context. Sub-agents are one of the component types a plugin can contain, alongside skills (knowledge and workflows) and connectors (links to your tools). Plugins are available on all paid Claude plans.